**Starting without a fallback notice on Bedrock or Agent Platform**

No fallback notice appears on Google Cloud's Agent Platform or Amazon Bedrock when a Claude Code user begins the session on a particular Opus or Sonnet version. That version becomes the session's default for the corresponding alias, so the startup check passes over the built-in default it displaced. Versions of Claude Code earlier than v2.1.211 ran the check anyway and could display a notice. Ways to name the starting version include `ANTHROPIC_MODEL`, the `model` setting and `--model`.